Technical writer Naomi wants to polish the wording of an error message while a library is being ported, and she notices that an empty value prints differently in the two languages. Amendment A2 (post-stress-test) to the run1-toml Translation Rulebook in anthropics/code-migration-kit-with-claude-code, covering the Python-to-TypeScript port of toml 0.10.2, treated those two cases differently.

The wording stays untouched. Encoder-side `ValueError` and `TypeError` map to `Error` and `TypeError` with byte-identical messages, because messages are part of the parity surface, the behavior on which port and original must match. The empty value is a permitted difference: `null` reaching `dump_value` renders as "null" where Python prints "None", which A2 accepted and parity-normalized. One related rule has no such leeway, since `null` inside inline tables is emitted, never skipped.